What a caller has in hand decides which spend limit read to make in a Claude Enterprise organization. With the ID of a particular spend limit, the call is `GET /v1/organizations/spend_limits/{spend_limit_id}`. With no ID and a need to see every current member's resolved cap, its origin (`source`) and the spend so far this period, the Spend Limits API call is `GET /v1/organizations/spend_limits/effective`.